**`BetaWebSearchToolResultBlockContent`**

`BetaWebSearchToolResultBlockContent` is the type of the content inside a web search tool result block in the Claude API beta Messages reference. It is a union with two forms. One form is `BetaWebSearchToolResultErrorObject`, an error object. The other is an array of `BetaWebSearchResultBlock` items, each of which is a search result with `type: "web_search_result"`.

```
BetaWebSearchToolResultBlockContent =
  BetaWebSearchToolResultErrorObject or array of BetaWebSearchResultBlock
```